No page and no search result comes back from the web tools with this Python networking setting in a Claude Managed Agents (beta) cloud environment:

```python
"networking": {
    "type": "limited",
    "allow_mcp_servers": True,
    "allow_package_managers": True,
}
```

Both flags are on, but they add no hosts for `web_search` or `web_fetch`. In `limited` mode these tools need their target hosts named, and any host you name becomes reachable from the sandbox as well. The missing field is `allowed_hosts`.